Independent research paths, separate components with clean interfaces and black-box verification suit subagents because each needs little from the rest of the system and can return a compact result. Anthropic recommends drawing boundaries this way, by context, and beginning a multi-agent system with the simplest workable pattern, whether generator-verifier, orchestrator-subagent or another. Dividing agents by problem type has them pass information back and forth and lose fidelity at every handoff, an effect that Anthropic's October 22, 2026 article on folding subagents calls a "telephone game."